A `multiagent` block of type `multiagent_20261001`, sent in an agent update, moves a Claude Managed Agents (beta) agent off the `coordinator` type. This one lists two subagents by ID and enables `claude-opus-5-6` as the advisor, the model that the primary thread consults for guidance:

```json
{
  "multiagent": {
    "type": "multiagent_20261001",
    "subagents": {
      "type": "enabled",
      "predefined_agents": [
        { "type": "agent", "id": "agent_01J8XkN5uT3vHpLqRfWdY2" },
        { "type": "agent", "id": "agent_01HqR2k7vXbZ9mNpL3wYcT" }
      ]
    },
    "advisor": { "type": "enabled", "model": "claude-opus-5-6" }
  }
}
```

Because `workflows` and `subagents.inline_agents` are absent, both default to enabled. Amazon Bedrock doesn't accept this type.